**A scripted run worked, yet the prompt came back**

Tomás writes release notes each Friday with a `claude -p` script. This week the script ran cleanly after his company changed its Claude Code settings. When he later opened Claude Code in his terminal, a security approval dialog was waiting, and he wondered why the earlier run hadn't settled it.

His company delivers settings through a Claude apps gateway policy, and Claude Code asks each developer to approve sensitive pushed settings such as hooks. A non-interactive run can't show that dialog. This covers `claude -p`, an Agent SDK session, and a session in Claude Desktop's Code tab.

Such a run applies the pushed settings for that run only and doesn't record them as approved. The developer's next interactive session therefore still shows the dialog. Tomás needs to review and approve the settings there.